**Questions and answers about the guide "Building Effective AI Agents"**

**What is the central claim?**
Anthropic's guide opens its executive summary this way: "Generative AI answers questions. AI agents solve problems." It holds that agents offer a potential for scaling operations that current automation could not deliver, in open-ended problem-solving, dynamic decision-making, and complex multistep processes with no predetermined path.

**What might that look like in daily work?**
The guide imagines an agent assigned to customer support escalations. With no human intervention, it could read the issue, look at the account history, consult knowledge bases, draft personalized responses and bring in specialists.

**Has agent work spread inside any company?**
The guide reported that at Coinbase, the cryptocurrency exchange, the Claude-powered platform had spawned 35-50 internal AI applications. It said this was changing how the company serves millions of users around the world.

**Does the guide include a caution?**
Yes. It says agents open up possibilities for organizations of every size and sector, but that implementing them takes careful consideration of architecture patterns, cost management and operational governance.

**Which topics does it cover?**
Readers find architecture patterns ranging from single agents to multi-agent orchestration, and technical requirements such as API capabilities, tool integration and memory management. The guide also treats security and compliance frameworks, implementation strategies for teams and infrastructure that scale with model improvements, and future-readiness indicators for systems that become more powerful as models improve without becoming more complex.